Copying a key into the old `.env` is only part of rolling back self-hosted Claude Managed Agents on Docker Compose after an upgrade in which you added encryption. Unencrypted secrets stop being usable as soon as a server has a key. So after you bring over the `CMA_STORE__CREDENTIALS_ENCRYPTION_KEY` line from the new `.env`, stop the old stack with `docker compose down` in its directory. Start the server from the new directory, run `reseal` there, and redeploy the old release last. This procedure resolves the log message `no encryption key is configured`.